**Containing the agent itself**

Containing an agent in Claude Managed Agents (beta) takes controls aimed at the agent. Restrict its network, for example by setting the environment's `networking.type` to `limited` with just the hosts it needs. Withhold Claude API keys and Claude API access tokens from it, including through a vault. Cloud sessions, whether or not a scheduled deployment launched them, offer no IP address that could be listed. These measures remain necessary after enabling IP allowlisting (beta), which applies to your own requests and is not dependable against an agent holding such a credential.